**Runbook question: which status code means "this model needs data retention"?**

*Writing on-call notes for our Claude API integration. One code or several?*

Two, depending on the model. The usual response is a 400 `invalid_request_error`:

```text
In order to access this model, your organization or workspace must have data retention enabled.
```

It appears when a model requires 30-day data retention and your legacy zero data retention (Legacy ZDR) arrangement doesn't cover that model. Claude Mythos models report the same condition as a 404 `not_found_error`.

Note in the runbook that the 404 is ambiguous: it can also mean you don't have access to the model at all. The on-call step for a Claude Mythos 404 is to have your account team confirm access before anyone turns on retention.